A small studio builds a game whose characters speak dialogue generated by Claude. The developer priced a full quality test from a trial run, and the total is more than the studio will spend on each round of prompt changes. Dropping the test is starting to look tempting.

A Claude eval has three levers for bringing the cost down:

- Switch the judge to a cheaper model. The judge is the model that grades outputs, and its input and output tokens count toward each case's cost.
- Cache more aggressively.
- Trim the input set to the discriminating cases, the ones that carry signal from round to round, as ranked from the pilot (the trial run).

The studio's dialogue is model-graded, so the judge swap is available. If the developer trims instead, the case count changes, and the cost formula needs to be presented again before running.